**Worked example: one mismarked request in a batch**

A company offers a document summarizing product built on the Claude API and has set up Linked billing, the beta Claude Platform OAuth feature through which a customer's own Claude organization pays for usage. Its customer Acme has linked its organization. One night the company submits a Message Batch of three requests, which differ in how they use the `billing_policy` field that names the payer.

| Request | How it's marked | Outcome | Who is billed |
| --- | --- | --- | --- |
| A | No `billing_policy` | Runs as usual | The company |
| B | `bill_to` set to `self` | Runs as usual | The company |
| C | Marked for Acme to pay | `errored` with `invalid_request_error` | Nobody |

Requests A and B show the two valid ways of sending batch work: both are paid for by the organization that submits the batch. Request C is refused because Message Batches can't bill a linked customer. Acme sees no charge for it, and the company isn't charged either. The refusal of C has no effect on A and B.

To get C's summary, the company has two options. It can resubmit the request in a batch at its own expense. Or it can send the request through the Messages API, which can bill Acme as long as the request uses no billable code execution features. With those features, a customer-billed request is rejected with a 400.